**Q: How ambitious should I be with what I give Claude Fable 5, and where do I start if I don't trust it yet?**

Anthropic recommends bringing Claude Fable 5 harder work than you are used to giving AI, including work that is messy or unclear or could take hours or days to finish. In Claude Cowork, the suggested method is to pick an outcome you are responsible for, say how you would judge it, and let Claude propose the steps.

For a starting point, Anthropic advises work you know how to verify, such as the first draft of next quarter's plan for your team. If you know the priorities well, you can quickly tell whether the draft holds up. Delegate bigger jobs as the results prove reliable.